No separate identity provider application is registered for the web console of a self-hosted Claude Managed Agents server; it uses the one that already lets developers log in from a terminal. One detail needs checking when several audiences are configured. The console looks at just the first value of `audiences` in the issuer entry when it checks a token, which means the terminal-login application's audience goes at the top.